**Two things a print-shop job must point at**

At a 3D-printing shop, a developer has already saved a Claude agent that checks customer orders, and has an environment ready. She now wants to start a run for one order and needs to say which saved setup it uses.

In Claude Managed Agents, a beta feature (header `managed-agents-2026-04-01`), a run is a session, and the Python call that creates it carries two references:

```python
session = client.beta.sessions.create(
    agent={"type": "agent", "id": agent.id, "version": agent.version},
    environment_id=environment.id,
)
```

The `agent` argument names the agent by ID and by version. Both values come from the object that `client.beta.agents.create()` returned; the server persists and versions agents. The `environment_id` argument ties the session to the environment. She then uses `session.id` to open the event stream and send the order as a task.